**The Realize Plugin: Purpose and Structure**

The Realize Plugin appears in the Claude plugin marketplace on claude.com. Its listing describes a way to work with Realize in natural language: a user can query campaigns, pull performance reports, and create or update campaigns, ad items and conversion rules. All of this is powered by the Realize remote MCP (MCP stands for Model Context Protocol).

The package has eight listed parts. The first is the Realize MCP itself, which connects to `mcp.realize.com`. The other seven are `accounts`, `campaigns`, `diagnose-tracking`, `discovery`, `manage-campaigns`, `optimize-campaign` and `realize-analyst`.

Two of these parts explain how a request gets started. `realize-analyst` is intended for the moment when a user asks, in ordinary words, about Realize campaigns, accounts, conversion tracking or performance data. It takes that request and routes it to the right Realize MCP tool, or to several tools when more than one is needed.

`accounts` supplies something those tools depend on. It discovers Realize accounts and captures the `account_id`, an identifier that every other Realize MCP tool requires. For this reason the listing states that `accounts` "Must run before any campaign or report query."

A request for a performance report shows how the two fit together. The user asks in plain language, which is the kind of request `realize-analyst` exists to route. The report query itself cannot come first, however, because the tool that answers it needs an `account_id`, and capturing that value is the job of `accounts`.